**Q: Claude Desktop says `Prompt is too long`, but our gateway logs show no request for the reply. The provider would have accepted it. What happened?**

This pattern appears when compaction fails on a model ID that the Claude Desktop session doesn't recognize, such as a routing alias whose `inferenceModels` entry doesn't set `behavesAs`. On such an ID, the session compacts near 200K tokens by sending a request that asks the model to summarize the conversation.

If that summary request fails, the turn stops with `Prompt is too long`. The session doesn't send the request for Claude's reply to your LLM gateway, even when the provider would accept it, which explains the missing log entry. If the model behind the ID accepts 1M-token requests, declare the 1M context window for it.